An agent that checks one tool's output before deciding on the next call needs its reasoning to survive the loop. In the Messages API, keeping it is the developer's job: each response's thinking blocks go back into `messages` unchanged, empty ones included, and they are mandatory alongside tool results. Done correctly, Claude reasons between calls and across turns, whether the task takes a single tool call or many. The setting behind this is adaptive thinking, `{"type": "adaptive"}` in the `thinking` field.